**Do I have to define a custom tool so my agent can search and update memories in a self-hosted sandbox?**

No custom tool is required. In a self-hosted Claude Managed Agents session, memories are files in a directory under `/mnt/memory/`, and the agent works on them with the regular `read`, `write`, `edit`, `glob` and `grep` tools. That works because `EnvironmentWorker`, the SDK worker, adds every store directory to the file tools' `allowed_roots`.

For a store that the agent should consult without changing, attach it at session creation with `access: "read_only"`. The worker adds such stores to `read_only_roots`. Mounting stores requires the Python, TypeScript or Go SDK worker; the `ant` CLI worker doesn't mount them.